A quarry operator wants its equipment-hours MCP server available to Claude in claude.ai. The infrastructure lead has ruled that the install gets no credential for changing which certificates are trusted.

For an MCP tunnel in Claude Enterprise, that credential is the setup token, and a deployment can go without it. The stack's proxy, `mcp-proxy`, still needs a server certificate from a certificate authority (CA) that the tunnel trusts. When the deployment can't have a setup token, or can't reach `api.anthropic.com`, the engineer creates the CA. This option is called "your own CA", and the CA key sits in the deployment.

One more question comes first: must that key stay out of the deployment too? If so, the engineer uses "your own server certificate", which means creating a dedicated CA and issuing and renewing the `mcp-proxy` certificate. With either option, the Owner skips creating a setup token.